**Checking whether a plugin's new sites were approved**

Goran's freight team ships an updated Claude plugin that adds two carrier websites. He is waiting on an admin to approve them and has sent three reminders without a reply.

The approval leaves a trace in the Compliance API's activity feed. `claude_plugin_listed_web_request_sites_accepted` records that an admin accepted the new sites in a plugin version for the organization, so that Claude can reach them. A colleague with access to the API can filter for that type on Goran's behalf:

```http
GET /v1/compliance/activities?activity_types[]=claude_plugin_listed_web_request_sites_accepted
```

The feed is paginated, and a page can contain fewer than `limit` activities even though `has_more` is `true`. The colleague should read pages until `has_more` is `false` before telling Goran that no acceptance appears.